The build breaks on an undefined name while a developer adds a second, consulting model to a birdwatching app's Go backend. He typed the date suffix one way on every identifier, assuming they would all match.

The feature is the Claude API's advisor tool (beta), and the Go SDK spells its date two ways. The union field `OfAdvisorTool20260301` and the struct `anthropic.BetaAdvisorTool20260301Param` run the digits together as `20260301`. The beta constant separates them with underscores: `anthropic.AnthropicBetaAdvisorTool2026_03_01`.

```go
Tools: []anthropic.BetaToolUnionParam{
    {OfAdvisorTool20260301: &anthropic.BetaAdvisorTool20260301Param{
        Model: "claude-opus-5-6",
    }},
},
Betas: []anthropic.AnthropicBeta{anthropic.AnthropicBetaAdvisorTool2026_03_01},
```

Both fields sit in the `anthropic.BetaMessageNewParams` passed to `client.Beta.Messages.New`. Once it compiles, he should check the models: the advisor must be >= the executor, the top-level model such as `claude-sonnet-5-6`, or the request returns 400.